Which parts of a horoscope-column writer's text generation will survive a move from 0.x to 1.x of the `anthropic` Python SDK? Its maintainer knows that one old module uses the early prompt-in, text-out style and that others adjust how varied Claude's wording is.

Version 1.x removed two features that affect generation requests. The first is the Text Completions API, recognizable by four strings. The second is the set of sampling parameters `temperature`, `top_p` and `top_k`.

```bash
rg -n -F -e "completions.create" -e "HUMAN_PROMPT" -e "AI_PROMPT" -e "max_tokens_to_sample"
rg -n -F -e "temperature" -e "top_p" -e "top_k"
```

Matches from the first search mark code on the removed API. Matches from the second count only when the value feeds an Anthropic SDK call; the same word used elsewhere in the project stays as it is.